**Q: I'm wiring up an alert that fires on Activity Feed events whenever sessions from a Cowork scheduled task get removed. Which event do I match on?**

There is no event to match. The Compliance API Activity Feed is silent about both steps: it does not record the user deleting the scheduled task, and it does not record the resulting deletion of the sessions that the task's runs started. An alert built on the feed would never fire for this.

Reacting afterward wouldn't save the content anyway. The remote session endpoints, available to Claude Enterprise organizations, stop returning a session once it is deleted, and its transcript cannot be recovered through the Compliance API. Export the transcripts you must keep on a regular schedule instead.